**`external_key_id` (Get External Key path parameter)**

`external_key_id` is the only path parameter of the Claude API's beta Get External Key endpoint, `GET /v1/organizations/external_keys/{external_key_id}`. It is a string that carries the ID of the External Key to retrieve, and its maximum length is 2048. The value replaces the placeholder in the URL, so a config with the ID `ekey_01SDCCSbTxrXDpWc1phhtcfK` is requested at `/v1/organizations/external_keys/ekey_01SDCCSbTxrXDpWc1phhtcfK`.